**How do I tell one 400 from another?**

Hi all, first project with the beta Claude Messages API. Several quite different mistakes all come back as HTTP 400. Where can I find something more specific for my code to branch on?

**Answer:** Look in the response body at `error.details.error_code`. That field holds the specific error codes of `POST /v1/messages`. For instance, `mcp_server_name_invalid`, `resumption_token_invalid` and `image_dimensions_too_large` all share status 400, and the code tells them apart.

These specific codes come in addition to the general HTTP errors, which any method of the API can return. On a streaming call, a code arrives with its HTTP status only if the API rejects the request before the stream starts.